**My understanding is that the Pitch Agent's guidance has you resize a chart right after pasting it, before fiddling with the legend. Is that the order?**

That is correct. The formatting standards of the pitch-deck skill in Anthropic's Pitch Agent plugin (anthropics/financial-services repository) lay out a five-step sizing workflow for charts and tables. Step one is to identify the dimensions of the target area. Step two is to paste the chart or table. Step three is to resize it immediately so it fills that target area. Step four is to verify that all text remains readable. Only in step five, and only if needed, do you adjust internal elements such as the legend position and axis labels.